Removing old tool results from a Claude conversation is not free when prompt caching is in use, because every clearing step triggers a cache write. An agent that clears a little at a time pays for that write again and again. Grouping the removals into a small number of big batches limits the expense, and that is the recommended way to use Claude Platform's context editing feature.